# Troubleshooting: Skip all approvals is missing, or won't go away (Claude Desktop on 3P)

**Skip all approvals**, also called bypass permissions mode, lets Claude edit files, run shell commands, use connectors, and open web pages in a task without asking. Nothing Claude does in this mode is reviewed by a safety classifier, and turning it on can put organization data at risk.

## Symptom: users can't choose the mode

Work through these causes in order.

1. **The app is too old.** The mode requires Claude Desktop 20.3155.0 or later.
2. **The key isn't set.** The mode stays off until the managed-configuration key `skipApprovalsEnabled` is `true`.
3. **The user is in the wrong place.** The choice exists for tasks and scheduled tasks in the Claude tab. Chats and project chats can't use it, and Code sessions don't follow `skipApprovalsEnabled`.
4. **Something overrides the key.** Any one of these three conditions switches the mode off even with `skipApprovalsEnabled` at `true`:
   - `disableBypassPermissionsMode` is `true`.
   - The device's Claude Code managed settings have `permissions.disableBypassPermissionsMode` set to `"disable"`.
   - The organization is HIPAA-ready and uses the Enterprise Admin Console.

The second override lives in Claude Code's managed settings on the device, so check there as well as in the Claude Desktop configuration.

## Symptom: open tasks need to stop skipping approvals

An administrator who enabled the mode and now wants it ended in tasks that users already have open should keep the key in the configuration and change its value. Set `skipApprovalsEnabled` to `false` instead of deleting it.